An architect tuning his drawing-checklist skill has one worry: the test might measure when some other model activates the skill, and the scores would say little about his own working sessions.

The skill-creator skill in Anthropic's claude-plugins-official GitHub repository handles this through the `--model` argument of `scripts.run_loop`, the script that optimizes a skill's description. It instructs Claude to use the model ID from its system prompt, meaning the model powering the current session. The stated reason is that the triggering test should match what the user actually experiences.

```bash
python -m scripts.run_loop \
  --eval-set <path-to-trigger-eval.json> \
  --skill-path <path-to-skill> \
  --model <model-id-powering-this-session> \
  --max-iterations 5 \
  --verbose
```

Claude fills in `<model-id-powering-this-session>` with that ID, so the architect's queries are tested on the model he is working with.